**Were all the single-value enums removed in C# SDK v13?**

*I understood that every one-member enum was deleted, so I figured `BetaPackagesType` is gone for good. Correct?*

Not quite. C# SDK v13 (Claude API version `2026-10-21`) removes the enum only for required one-value properties. Optional ones, for example `BetaManagedAgentsGlobToolConfigParams.Type`, still have theirs. `BetaPackagesType` is one of two such beta enums that exist under a new name:

| v12 | v13 |
| --- | --- |
| `BetaManagedAgentsBashToolConfigParamsType` | `Anthropic.Models.Beta.Agents.Type` |
| `BetaPackagesType` | `Anthropic.Models.Beta.Environments.Type` |

Point your references at the v13 names. Both are called `Type` and differ only by namespace.